A manufacturer built its own skills and plugins for Claude, and its cost report now shows less spend on them, along with an unfamiliar plugin name. The report pulls from the Claude Enterprise Analytics API.

The session counting change announced on November 20, 2026 can cause this. For chats in Chat and Cowork unified that the change reached, the API does not get the names of some skills and plugins that Anthropic did not make, such as an organization's own. Three endpoints show the effect:

- **List User Activity:** `distinct_skills_used_count` can leave out these skills, so its total across the `chat` and `sessions` objects can be lower.
- **Get Skill Usage:** spend for these skills can omit these chats. `estimated_overage_spend` can be lower, and `attributed_list_price` can be lower or `null`.
- **Get Plugin Usage:** these plugins can appear under the `plugin_name` value `third-party`.